Some runs of a Go energy-tariff comparison tool log no calculation output at all. Claude both searches online and runs code in these requests, and the response handler has a case only for `BashCodeExecutionToolResultBlock`.

A second block type explains the gap. In the Anthropic Go SDK, when another tool in the request lists code execution in its `AllowedCallers`, as `web_search_20260209` and later do by default, the output can come back as a `CodeExecutionToolResultBlock`. That block has the same `Content.Stderr` and `Content.ReturnCode`, and it has `Content.Stdout` unless the result is encrypted. The type switch on `block.AsAny()` needs another case:

```go
case anthropic.CodeExecutionToolResultBlock:
    switch b.Content.Type {
    case "code_execution_result":
        fmt.Println("stdout:", b.Content.Stdout, "exit:", b.Content.ReturnCode)
    case "encrypted_code_execution_result": // no readable stdout
        fmt.Println("encrypted output, exit:", b.Content.ReturnCode, "stderr:", b.Content.Stderr)
    default:
        fmt.Println("error:", b.Content.ErrorCode)
    }
```

The existing `BashCodeExecutionToolResultBlock` case stays in place.